Per-metric columns in a Claude app's eval report give each confusion-matrix metric, such as precision, recall and false-positive rate, a place of its own. The confusion matrix is the breakdown of classification results by true and predicted label. Laid out this way, the report shows when one metric rose at another's expense, which lets the app's owner decide which side of the tradeoff matters for the product.